A publisher's continuity checker splits a fantasy trilogy into pieces, sends each to Claude Haiku 4.5, and stitches the notes together. Contradictions between book one and book three slip through, and the developer would rather send all 600,000 tokens together.

On Claude Models on Google Cloud (Google managed), the context window depends on the model. Claude 4.6 and later models have 1M tokens, and so does Claude Mythos Preview, a research preview offered to invited customers. Other Claude models, Claude Haiku 4.5 among them, have 200k tokens.

Changing the model ID from `claude-haiku-4-5@20251001` to a 4.6-or-later one such as `claude-sonnet-4-6` gives the trilogy room to fit. A separate ceiling still applies to any model: Agent Platform limits request payloads to 30 MB, which large documents can reach before the token limit.